Before switching a grant-writing assistant from Claude Opus 5 to the current Opus model, Claude Opus 5.6, its developer wants a list of what differs and what stays put.

| | Claude Opus 5 | Claude Opus 5.6 |
| :-- | :-- | :-- |
| Input / output per million tokens | $5 / $25 | $4 / $20 |
| Thinking | Adaptive | Adaptive (always on) |
| Default effort | `high` | `medium` |
| Knowledge cutoff | May 2026 | Oct 2026 |

Both models have a 1M-token context window and a 128K max output on the synchronous Messages API.

The default effort deserves attention. Adaptive thinking lets the model decide how much to think, steered by the effort parameter. If the assistant never sets effort on the Claude API, it runs at `high` on Claude Opus 5 and would run at `medium` on Claude Opus 5.6.